**A disk that fills up after short jobs end**

A real-estate photo service starts hundreds of brief sessions a day, each of which resizes a batch of images. It runs self-hosted Claude Managed Agents with Docker Compose on a modest server. After the upgrade from 0.16.0 to 0.20.0, free space shrinks steadily even though most sessions went idle days ago.

On Docker Compose, after an upgrade from 0.16.0 or earlier, each session's `/workspace` usually stays for 7 idle days. The host needs disk space for all of those directories.

To keep them for less time, set `CMA_SANDBOX_WORKSPACE_KEEP` in `.env` to a shorter value such as `3d`:

```bash
CMA_SANDBOX_WORKSPACE_KEEP=3d
```

The photo service can budget disk for about a week of workspaces or choose the shorter period.